A freelancer took over a horoscope-writing site in the second week of September 2024. The owner wanted new features added to the existing code, which still called a Claude 1 model, and asked whether the model underneath was a safe base for months of further work.

It was not. The Claude Platform release notes of September 4, 2024 had announced the deprecation of the Claude 1 models and pointed readers to the Model deprecations page for more information. The freelancer's sound advice was to move the site to a newer model first and build the features afterward.

Deprecation was followed by a second step: the Claude 1 and Instant models were retired on November 6, 2024. September 4, 2024 was the date of the deprecation announcement, and November 6, 2024 was the date of retirement.